**Racing a second attempt against a slow one**

When a Claude API task has not finished by a chosen deadline, an application can launch another attempt in parallel and accept the earlier of the two results. This technique is called hedging, and the extra attempt is a hedged request. One condition governs its use: the operation has to be safe if it executes twice. Anything that fails that test should not be hedged.